When a job has no need for the web, a Claude Managed Agents agent should keep both web tools off, and enable them only if the job as described requires it. Such per-tool switches sit apart from the toolset-wide default, where the auto permission policy is chosen; that policy lets a call pause until it is approved. In the Claude PHP SDK's beta classes (1.0.0+; older versions need `type:` on most `::with()` calls), the switches go in `configs:` and the default in `defaultConfig:` of `BetaManagedAgentsAgentToolset20260401Params::with()`.

```php
$default = BetaManagedAgentsAgentToolsetDefaultConfigParams::with(
    permissionPolicy: BetaManagedAgentsAutoPolicy::with(),
);
$perTool = [
    BetaManagedAgentsWebFetchToolConfigParams::with(enabled: false),
    BetaManagedAgentsWebSearchToolConfigParams::with(enabled: false),
];
$toolset = BetaManagedAgentsAgentToolset20260401Params::with(
    defaultConfig: $default,
    configs: $perTool,
);
```